**What the `idle` status doesn't promise**

`idle` is a session status in Claude Managed Agents (beta), and it isn't a guarantee that the session can be archived or deleted. While a workflow run (the execution of a program the agent wrote to run other agents) is open, either request might return 400 regardless of the session's status, or it might succeed. The error's `error.details.error_code` can be `"workflow_run_open"`. Ask the agent to stop its runs or wait until each has ended, and then send the archive or delete once the session is `idle`.